**Email-agent demo: how do I react when a message gets archived?**

Write a listener with `event: "email_archived"`. In the email-agent demo (anthropics/claude-agent-sdk-demos), listeners are TypeScript scripts with a `config` and a `handler`, and this event triggers when an email is archived. The handler is given the `Email` object and a `ListenerContext`, the object that provides notifications and email actions.

The `track_archived` example ("Track Archived Emails") logs important mail that gets archived:

```typescript
export async function handler(email: Email, context: ListenerContext): Promise<void> {
  if (!email.from.includes("important-sender.com")) return;

  await context.notify(`Archived important email: ${email.subject}`, {
    priority: "low"
  });
}
```

Only messages whose `email.from` includes "important-sender.com" produce a notification, and it goes out at `priority: "low"`. Archived mail from any other sender hits the early return and is ignored.